A contractor hired to build a pet-food subscription chatbot can call Claude from his terminal without trouble. Now the client asks him to handle some organization administration too, and he assumes that his ordinary sign-in covers it.

It doesn't. Organization-administration endpoints of the Claude API use `org:admin`, a privileged OAuth scope (a permission carried by the login's tokens), and a default `ant auth login` in the `ant` CLI doesn't request it. With `ant` 1.39.0 or later he can ask for it on a dedicated profile:

```sh
ant auth login --profile admin --admin --base-url https://api.anthropic.com
```

Asking settles only half of it. The server grants a privileged scope only when the user's role actually has it, so a contractor whose role lacks it won't receive `org:admin` whichever flag he passes. `ant auth status` shows what the active token carries. This login also makes `admin` the active profile.